**What do I log to track down a "request body does not match" error?**

*My fallback credit retry on the Claude API keeps being rejected as different from the refused request. A text diff shows only indentation and reordered fields.*

Those differences are harmless, since neither whitespace nor key order affects the match. In the fallback credit beta (`fallback-credit-2026-07-01`), a refusal's token redeems only on a retry that matches the refused request. Log four things and compare them in pairs: the two request bodies and the two `anthropic-beta` headers.

The headers deserve the same attention as the bodies. A beta that is present on just one request can trigger the very same error message as a body difference. Also confirm that your code didn't strip thinking blocks before the retry.